The trip activity for the Inference hooks circuit breaker, `inference_hooks_circuit_breaker_tripped`, is written to a Claude Enterprise organization's Activity Feed once for each trip, however many requests are affected, and only if the Compliance API is enabled. While the breaker stays tripped and your AI security server goes uncontacted, the feed gets no per-request Inference hooks activities. That single entry is therefore all the feed holds for the window. When the breaker recovers automatically, no activity marks the recovery in any mode.